**When is it safe to revoke the old CA after moving a Claude Enterprise MCP tunnel to the one setup added, and how do we pick the right entry?**

Revoke the old certificate authority (CA) only after the tool call test passes, using the procedure for revoking an unused certificate. You list the CA fingerprint of each install of the tunnel, stopped ones included, and add any old CA that a proxy might still serve. An Owner compares that list with the unrevoked CAs under **Certificates**. The old CA is the entry absent from your list, and the Owner revokes it. If every CA is listed, revoke nothing. Requests fail at once on an install still using a revoked CA. Research preview tunnels require release 3.0.0 or later.